**Ready-made skills for daily rundowns in Claude Cowork**

A Claude Cowork user who wants Claude to read their calendar and channels and rank what matters can begin from skills that are already built with that structure. Those skills are `/start` for the morning and `/update` for the evening. They arrive in a plugin whose skills also cover inbox sweeps, daily rundowns, meeting prep and decision logs: the Productivity plugin.